**Why not press Enter anyway after typing failed?**

Carrying on would act on a page state that was never intended. When `claude-opus-5-6` sends `left_click`, `type` and `key` in one turn through the browser use tool (`browser_toolset_20260801`) on the Claude API, the Enter key press is planned as if the query had already been typed. If typing failed, that assumption is false. Skipping it, and replying with `is_error: true` and `Not executed: an earlier action in this turn failed.`, follows the halt rule for batches.